An internal dashboard that shows previously submitted Claude Message Batches (Messages API requests handled asynchronously in bulk) needs a way to walk through them. The Go SDK supplies an iterator that pages automatically for this job. A limit goes in `anthropic.MessageBatchListParams`, with the number wrapped as `anthropic.Int(20)`, and the call that yields the iterator is `client.Messages.Batches.ListAutoPaging`.

```go
params := anthropic.MessageBatchListParams{Limit: anthropic.Int(20)}
iter := client.Messages.Batches.ListAutoPaging(ctx, params)
for iter.Next() {
    fmt.Println(iter.Current().ID)
}
if err := iter.Err(); err != nil {
    log.Fatal(err)
}
```